Claude Managed Agents sandbox pods on Kubernetes cannot be assigned the ServiceAccount named `default`, because `cma-dispatcher` refuses that value for `-sandbox-service-account`. Left unset, the account is `cma-sandbox`. The same name is assumed for the SandboxWarmPool that SandboxClaims check out from, set with `-warm-pool`, and for the SandboxTemplate used when Sandboxes are created directly, set with `-sandbox-template`. The pods' projected tokens have the audience `cma-dispatcher` unless `-token-audience` changes it, and the sandboxes' namespace comes from the service-account mount unless `-namespace` supplies one.